**Four beliefs about prompting Claude that don't hold up**

The corrections below concern current Claude models, including Claude 4.6 and later models and Claude Haiku 4.5.

**"The question should come first, so that Claude knows what to look for."** For inputs of 20k+ tokens, the better order is the reverse. Long documents belong near the top, with the query, instructions and examples beneath them, and all models perform better this way. Tests showed that a closing query can lift response quality by up to 30 percent, with the effect most marked on complex, multidocument inputs.

**"Near-identical examples make the pattern clearer."** Examples in a prompt, a technique known as few-shot prompting, teach whatever they share. If every sample recipe summary happens to be about soup and three sentences long, Claude may pick up those accidents as a pattern. Vary the samples and include edge cases.

**"A role needs paragraphs of backstory to matter."** A single sentence in the system prompt makes a difference. "You are a helpful coding assistant specializing in Python." already focuses Claude's behavior and tone on that use case.

**"Any XML tag name will do, and flat tags are enough."** Good tag names describe their content, and they stay the same across all of an application's prompts. Where the content has a natural hierarchy, the tags should nest to reflect it, with documents inside `<documents>` and each one inside `<document index="n">`:

```xml
<documents>
  <document index="1">{{FIRST_TEXT}}</document>
  <document index="2">{{SECOND_TEXT}}</document>
</documents>
```